Directory paths get lost when individual plugin files are handed to the Anthropic Python SDK as plain file objects, since only the base name is transmitted. To preserve a path such as `skills/account-research/SKILL.md` when creating a plugin with the Claude Enterprise Plugins API, pair each path with its open file. These `(filename, file)` tuples go in the `files` argument of `client.organization.plugins.create`:

```python
client = anthropic.Anthropic()

with (
    open(".claude-plugin/plugin.json", "rb") as manifest,
    open("skills/account-research/SKILL.md", "rb") as skill_md,
):
    files = [
        (".claude-plugin/plugin.json", manifest),
        ("skills/account-research/SKILL.md", skill_md),
    ]
    plugin = client.organization.plugins.create(
        files=files,
        marketplace_id="marketplace_01Lp8uM5qS1yG6tV3aW4kQ7r",
    )
```